**Q: I don't keep my notes in any cloud drive. My understanding is that the law-student plugin works fine without one. Correct?**

Correct. The law-student plugin in Anthropic's claude-for-legal repository can work with document storage (Google Drive, SharePoint, Box or Dropbox) for saving outlines, flashcard decks and notes, but no connector is required. Its cold-start-interview skill states: "Every feature works with local file access alone." Where a feature would use a connector that you lack, the skill says it falls back to a manual alternative instead of failing silently. Without Box connected, for example, you paste documents in where the connector would have pulled them automatically.